**`BetaManagedAgentsMemoryStoreResource`**

`BetaManagedAgentsMemoryStoreResource` is an object in the Claude API's Managed Agents beta that represents a memory store attached to an agent session. It is one of three objects that the Get Session Resource endpoint (`GET /v1/sessions/{session_id}/resources/{resource_id}`) can return. The other two are `BetaManagedAgentsGitHubRepositoryResource` and `BetaManagedAgentsFileResource`, which cover GitHub repository resources and file resources.